**ReadResourceRequest and ReadResourceResult**

ReadResourceRequest is the message that a Model Context Protocol (MCP) client sends to an MCP server to read a resource, a piece of data the server exposes. The request carries a URI that identifies the resource. The server answers with a ReadResourceResult. On an example document server, a ReadResourceRequest for `docs://documents` produces a ReadResourceResult that holds a list of document names.